Diego, a designer, gets a message from a developer: "I need a little picture for our Claude Desktop add-on." The only asset on his drive is a 128×128 JPEG with a white background, and he wants to know whether it will do.

It will not. The add-on is an MCP Bundle (`.mcpb`), a zip archive containing a local MCP server and a `manifest.json`, and its icon has set requirements. The format is PNG with transparency, which rules out the JPEG. The minimum size is 256×256px, which rules out 128×128, and the recommended size is 512×512px. Diego re-exports the logo from the original artwork as a 512×512px transparent PNG named `icon.png`. The developer puts it in the bundle root and references it in `manifest.json`. The icon is optional, though including one is recommended.